**Q: In Claude Approvals conditions I've been writing just the classifier's name. My new classifier returns more than one answer, so which one does the bare name read?**

The bare name isn't enough there. A classifier's name alone reads its only output, where an output is an answer declared under `outputs` in `def.yml`:

```
"repo/change_risk <= medium"
```

When the definition has several outputs, the `.output` form is required. Add a dot and the output's name to read that one output:

```
"repo/api_review.breaking = yes"
```

This condition reads the `breaking` output of the custom classifier `repo/api_review`. Claude Approvals is in public beta for organizations on Team and Enterprise plans.